**Q: If I click a Claude Code deep link for a repo, it puts me on `main`, yes? I'm mid-work on a feature branch.**

No. A Claude Code deep link, the `claude-cli://` URL that opens a session in a new terminal window, does not change which Git branch is checked out. The session opens in whatever state the resolved directory is currently in. If your clone has a feature branch checked out when you click, Claude Code starts on that feature branch.

Keep this in mind when a link's prompt mentions a branch. Text such as "Check recent commits to main" is only the pre-filled prompt and doesn't switch anything. With the `repo` parameter, the directory is the clone or worktree where you last ran `claude`, and the welcome header shows its path.